**Beyond the templates, what does Anthropic's value-creation-plan skill say about working with management and checking that the plan holds up?**

The `value-creation-plan` skill in the anthropics/financial-services repository gives three pieces of guidance here. It calls management buy-in critical and says to co-develop the plan, not impose it. On measurement, it says to track P&L (profit and loss) impact at the level of each initiative, not just top-line EBITDA, and gives its reason: "you need to know what's working". For the assumptions behind the plan, the instruction is to always pressure-test them with operating partners or industry experts.